Hana clones an open-source repository to evaluate it and plans to run `claude -p` against it from a script. She has never marked the folder as trusted, so she assumes nothing in it can change what Claude may do.

That assumption is unsafe. Claude Code applies the `allowed-tools` frontmatter field of a project skill (a `SKILL.md` checked into the repository) even in a `-p` run in a folder she has never trusted. The field lets Claude use listed tools without approval prompts, so a skill can grant itself broad access.

Before running Claude Code there, Hana should open the repository's skills and read each `allowed-tools` line. An administrator who wants the field withheld from repository skills across an organization can set `allowManagedPermissionRulesOnly` in managed settings, which for project and personal skills requires Claude Code v2.1.282 or later.